**Internal use as the trigger for the exemption on AWS and Google Cloud**

Internal use is the organization setting that brings the data retention exemption on Claude Platform on AWS and on Claude Models on Google Cloud (Anthropic managed). For a company approved through the Enterprise Frontier Safeguards (EFS, in beta) application, an eligible organization gets the exemption once it has that setting. Eligibility requires Legacy zero data retention (Legacy ZDR) already in place and HIPAA readiness not turned on. The exemption lets the organization use supported Covered Models, which otherwise require data retention, under Legacy ZDR.